Asset Fiat Values (`DAILY_ASSET_PRICING`) is the TRES Finance report that gives hourly asset pricing for a day. Each export covers a single 24-hour period. The tres-report-advisor skill in the TRES Finance plugin for Claude Code notes the consequence: a user who wants pricing across several days has to generate multiple exports of the report.